`### ERP scope` is the part of a plant's profile that sets the filters for Infor M3 pulls in the Claude for Manufacturing plugin. According to the plugin, M3 scopes data by facility and warehouse, whereas Oracle NetSuite scopes by subsidiary and location, and M3's company and division come from the signed-in user. Every M3 pull must be filtered by the facility and warehouses listed under `### ERP scope` and by the date window. An unfiltered search is never allowed.